Carlos, a freelance developer, leaves Claude Code open through long client calls. He comes back to an old conversation and types a new request straight into it. He has also discovered, far too late, a background install script sitting at a yes/no question.

Claude Code 2.1.84 (March 26, 2026) brought a reminder for each situation. It added an idle-return prompt that nudges users returning after 75 or more minutes to run `/clear`, reducing unnecessary token re-caching on stale sessions. When Carlos sees the nudge and no longer needs the old conversation, he runs `/clear` and starts fresh. The prompt is a suggestion, so the choice stays with him.

The same release made background bash tasks that appear stuck on an interactive prompt surface a notification after about 45 seconds, which tells Carlos to go and look at the waiting script.